Rashid looks after a university lab where home folders are small. He wants everything Claude Code saves to live on a roomier disk, and his first attempt, an entry in a course repository's project settings, did nothing.

The right variable is `CLAUDE_CONFIG_DIR`, which overrides Claude Code's configuration directory, `~/.claude` by default. All settings, session history, and plugins are stored under that path. Claude Code ignores the variable in project and local settings, which explains the failed attempt. It can be set in the shell, in user settings, or in managed settings.

In a settings file the path must be absolute, because no shell processes the value and shorthand such as `~` or `$HOME` stays as typed:

```json
{
  "env": {
    "CLAUDE_CONFIG_DIR": "/data/rashid/claude-config"
  }
}
```

From a shell, `export CLAUDE_CONFIG_DIR=/data/rashid/claude-config` before launching `claude` applies it for that terminal session.